**Q: Any downside to leaving all my connectors switched on in Claude?**

There is one: they take up context. Tools and connectors in Claude are token-intensive, and tokens are what the context window, the space available for a conversation, is measured in. Being mindful of how many tools and connectors you have active helps maximize the context that remains available.

If a conversation needs only one or two connectors, consider whether the rest need to be active for it. This is still useful on paid Claude plans, where context is managed automatically for most conversations when code execution is enabled, because you can continue to optimize how the available space is used.